A front-end developer at a fitness studio, Tomás, has built live Zoom classes into the members' website with the Meeting SDK Web's Component View. His manager now asks him to label each person who joins so that they can be recognised in later classes, and he needs to know where that label goes in his code.

The label is a tracking ID, a value that identifies users across sessions. The Meeting SDK Web reference in the partner-built Zoom plugin, part of Anthropic's knowledge-work-plugins repository, shows that in Component View it is a `trackingId` string in the options object of `await client.join({...})`. It sits alongside `sdkKey`, `signature`, `meetingNumber` and `userName`:

```javascript
await client.join({
  sdkKey: SDK_KEY,
  signature: signature,
  meetingNumber: meetingNumber,
  userName: 'User Name',
  trackingId: 'your-tracking-id-here'
});
```

Tomás replaces the placeholder `'your-tracking-id-here'` with the member's identifier.